A searcher may remember a feature of a Slack message better than its wording. If the message had a file attached, `has:file` selects it, and if it contained a link, `has:link` does. A pinned message is matched by `has:pin`, and one bearing a specific reaction by `has::emoji:`. Limiting results to threaded messages only is the job of `is:thread`. The slack-search skill in the Slack plugin of anthropics/knowledge-work-plugins collects these five modifiers under the name content filters.